**Sending each support ticket to the right team's prompt**

A login problem, a disputed charge and a how-to question each call for a different kind of reply. One way to handle the mix is to analyze a ticket's content first and then pass it to a prompt written for the appropriate team. This pattern is called routing, and a worked Python example appears in the Claude Cookbook recipe "Basic workflows" (December 19, 2024), alongside prompt-chaining and parallelization. Developers who borrow from it should treat it as a demonstration of the idea, because the example is not production code.